Anthropic's Claude for legal adoption roadmap names five use cases for compliance and regulatory teams. They are regulatory filing preparation and review; audit response and gap analysis; policy drafting and jurisdictional comparison; AI governance and vendor review; and KYC/AML (know your customer and anti-money laundering) screening and escalation. The roadmap describes these teams as working across structured filings and unstructured guidance, much of it in regulated jurisdictions. It presents its practice use cases as illustrative rather than exhaustive.